# Protection at rest in Claude Desktop on third-party (3P)

Claude Desktop on third-party (3P) stores its data in an application-data directory of its own, separate from the one that standard Claude Desktop uses. Three layers determine how well those files are protected: file permissions, the app's own encryption, and the device's disk encryption.

**File permissions.** A standard OS account cannot read another user's application-data directory on the same machine. An administrator can. On macOS and Linux, the app sets owner-only permissions when it creates the directory. On Windows, the directory takes whatever permissions the user's profile has.

**Encryption by the app.** This layer is narrow. The app uses the operating system's secure storage for some credentials, including API keys saved from the in-app configuration window and the OAuth tokens of managed MCP servers. Conversations and settings are not encrypted, and neither is the locally applied configuration apart from its API keys. On Windows and Linux, two more items stay unencrypted: the user's sign-ins to plugin servers, and secret plugin settings entered in **Code**.

**Full-disk encryption.** For everything that the app leaves unencrypted, protection at rest comes from the device, through a tool such as FileVault or BitLocker.

Crash dumps belong with the unencrypted files. After a crash, the app can write a dump into `Crashpad/`, `Crashpad-local/`, or `Crashpad-log/` inside the application-data directory. A dump has no encryption, and it can contain conversation text or a credential. These three folders should be excluded from backups, together with `sentry/queue/`, where unsent crash reports wait.